Of the Claude models that think adaptively by default, three let a Messages API request shut thinking off with `{"type": "disabled"}`. Two of them, Claude Opus 5 and Claude Haiku 5.5, allow it only at `high` effort or lower. The third has no such effort limit on the value, and that model is Claude Sonnet 5. A developer porting older code to Sonnet 5 should still remove any `thinking` type of `"enabled"`, because extended thinking with a token budget returns a 400 error on it.